**Q: Honest question from someone who'd rather just start running things: what has to be settled before a measured Claude API latency search kicks off?**

The plan, which is stage one. A measured search compares many latency changes on an eval, and four things get agreed up front: the levers (candidate changes) that are in, the levers that are out with the reason for each, the budget for measuring, and the cost limit per task. It is a short document, about a screenful. It states what will run, in what order, how long it takes, the price as a range, and what you will have at the end. If you have already named a budget and said not to wait, the plan counts as agreed: it goes at the top of the report and work starts.